The "Project License" of the Model Context Protocol (MCP) project is the Apache License, Version 2.0, available at https://www.apache.org/licenses/LICENSE-2.0. Code and specification contributions to MCP must be made under it, and outbound code and specifications are made available under it too. The Core Maintainers, who drive the project's overall direction, may approve an alternative open license or licenses for inbound or outbound contributions on an exception basis.